The Valuecase App on the Claude marketplace lists several tools for retrieving the structure and details of a space, a space being a digital sales room or onboarding space in Valuecase. These tools are `get_space_summary`, `get_space_content_tree`, `get_content_outline`, `get_block`, `get_block_types` and `get_visibility_options`. Every name in this group begins with the prefix `get_`.